The TRES Finance `reconciliation` query, as written in the `tres-recon-gaps` skill of the TRES Finance plugin for Claude Code, returns a `totalCount` and a list of `results`. Each result has scalar fields, two nested objects named `belongsTo` and `asset`, and two fields about pending transactions:

```graphql
reconciliation(limit: $limit, offset: $offset, endDate: $endDate) {
  totalCount
  results {
    id
    amount
    calculatedBalance
    state
    status
    gap
    belongsTo {
      id
      name
      identifier
    }
    asset {
      key
      identifier
      symbol
      platform
    }
    pendingTransactionsCount
    pendingTransactionsTotalAmount
  }
}
```